**I'm looking for Claude Haiku 4.5 in Microsoft Foundry and can't spot the ID with the date on it that I know from the Claude API. Is the naming different?**

It is. Microsoft Foundry lists Claude models from before the 4.6 generation by an ID without the snapshot date. Two other platforms do the same: Amazon Bedrock (`bedrock-mantle`) and Claude Platform on AWS.

On the Claude API, these earlier models have IDs ending in a date, like `claude-haiku-4-5-20251001`, so searching for that string is the wrong approach on those three platforms. Each of them has its own model table giving the ID to use, so copy the value from there. Keep the two Bedrock endpoints apart as well, because `bedrock-runtime` does use dated IDs for these models.